# How to list federation rules with the Claude API

The Claude API's List Federation Rules endpoint, `GET /v1/organizations/federation_rules`, returns the federation rules in your organization. A first call takes three steps.

**1. Get the right credential.** This endpoint requires an OAuth access token that carries the `org:admin` scope. An Admin API key does not work here, because the endpoint does not accept that kind of key. There are two ways to obtain a suitable token. You can log in with the `ant` command and request the scope:

```bash
ant auth login --scope org:admin
```

The other route is a workload identity federation (WIF) rule, which can also be the origin of the `org:admin` token.

**2. Send the request.** Pass the token as a bearer credential in the `Authorization` header:

```bash
curl https://api.anthropic.com/v1/organizations/federation_rules \
    -H 'anthropic-version: 2026-10-21' \
    -H "Authorization: Bearer $ANTHROPIC_API_KEY"
```

The variable name `ANTHROPIC_API_KEY` in this command can mislead. Whatever the shell variable is called, its value has to be the `org:admin` OAuth access token from step 1 and not an Admin API key.

**3. Decide on the version header.** The `anthropic-version` header takes a string and is optional for this endpoint. The command above sets it to `2026-10-21`.

No query parameter is required, so the bare path shown in step 2 is a complete request. A successful call answers with status 200 and a JSON body that holds the rules.